`docker compose down --remove-orphans -v` and `docker volume rm` together erase the data of a self-hosted Claude Managed Agents Docker Compose stack. The first deletes the database, and the second deletes the session volumes selected by a label filter:

```bash
docker compose down --remove-orphans -v
docker volume rm $(docker volume ls -q --filter label=cma-server.project=cma-server)
```

Agents, sessions and their files are gone permanently afterward. With a custom Compose project name, export it as `COMPOSE_PROJECT_NAME` first and put it after `project=` in the filter.